A landscaping company's cleanup tool shows a "here's what you'll lose" preview before it clears a finished job's Slack channel from Claude. The developer builds that preview entirely from API responses, and a crew lead notices that the channel's plugins aren't listed.

The preview is incomplete because the Claude Tag API (beta, Claude Enterprise organizations only) doesn't show some channel configuration. Examples include the channel's own lists of plugins, skills, and channel managers. Channel removal deletes that hidden configuration along with the stored settings, and a removal can't be undone.

The fix is a manual step in the tool's flow: someone opens the channel in claude.ai and reviews it before the delete request with the `slch_` ID is sent. The preview screen can say outright that it omits configuration that the API doesn't show.